**Checking what a Claude Code mod's hook returned**

After a test fires an event at a Claude Code mod, it needs to compare the result with what should have happened: an exact string, a matching array, a particular length. In the mod test kit, the TypeScript library in `claude-code/testing`, that comparison is written by wrapping the value and then naming the assertion, such as `toBe`, `toEqual` or `toHaveLength`. To confirm that something is not the case, `.not` goes just before the assertion. The wrapper function is `expect`, and these assertions are its own set.

```typescript
expect(toasts).toEqual(['Time is up'])
expect(toasts).not.toEqual([])
```